Core quality, the first group in the checklist for effective Agent Skills, includes three items about how a Skill is worded. Terminology should be consistent throughout, so one concept keeps one term. Examples should be concrete, not abstract: a real command like `python scripts/pdf_to_images.py form.pdf` shows more than a general remark about converting files. Workflows should have clear steps, such as a numbered sequence that Claude can follow. Authors verify these items before they share the Skill.